**Can I change the system prompt or tool list halfway through a Ruby tool runner run?**

*I'm using the beta tool runner in Anthropic's Ruby SDK, and I assumed it resends my full history on every request, so swapping the system prompt mid-run should be harmless. Is that right?*

Not by default. The runner, `client.beta.messages.tool_runner`, executes Claude's tool calls in a loop and keeps its conversation in a message thread unless told otherwise. On a thread, `system_` and `tools` cannot change during the run. Pass `thread: false` and the runner sends the whole history with every request, which is also the only mode in which those two parameters may change:

```ruby
runner = client.beta.messages.tool_runner(
  model: "claude-sonnet-5-6",
  max_tokens: 1024,
  thread: false,
  messages: [{role: "user", content: "What's 15 * 7?"}],
  tools: [tool]
)
```